The cache-read price on the Claude API is what a model charges for input tokens served from the prompt cache, expressed as a multiple of that model's input price. The multiplier differs by model, so no one figure covers all of them. For Claude Opus 5.5 it is 0.05x: uncached input lists at $4.00 per million tokens and cache reads at $0.20 per million. Look up the cache-read price separately for each model being costed.